# Configuration review: two gateway keys for Claude Desktop on 3P

An administrator proposed these values for a Claude Desktop on third-party (3P) fleet that uses a self-hosted LLM gateway as its inference provider.

| Where | Setting | Proposed value |
|---|---|---|
| Claude Desktop on 3P | `inferenceStreamIdleTimeoutSec` | `1500` |
| Claude Code managed settings | `CLAUDE_STREAM_IDLE_TIMEOUT_MS` | already set |
| Claude Desktop on 3P | `inferenceGatewayAutoModeServerChecks` | `false` |

**Comment 1: 1500 is valid, but the Code tab gains nothing past 900.** `inferenceStreamIdleTimeoutSec` is the number of extra seconds to wait for model output while a streaming response carries only keep-alive pings, and it works with the gateway provider only. The allowed range is 300 to 1,800 (default 300, since version 1.44121.1). A Code tab session ends after 16 minutes of silence, so anything above 900 has no further effect on that tab.

**Comment 2: the two timeouts overlap.** As long as `inferenceStreamIdleTimeoutSec` is set, it wins over `CLAUDE_STREAM_IDLE_TIMEOUT_MS` in Claude Code's managed settings for sessions that the app starts. Tune those sessions through the Claude Desktop key.

**Comment 3: `false` will not govern Auto mode for good.** `inferenceGatewayAutoModeServerChecks` (Server-side Auto mode checks, a boolean since version 4.16336.0) sends session details so that your provider checks risky actions. It is deprecated for Auto mode: off will cover only shell commands outside Auto mode. Its replacement is the **Allow Auto mode** setting, and turning that off is how to keep session details from your provider in Code. Note the cost of `false` too: while the key is off, Manual shell commands in the Claude tab get no check.